When menu photos are missing from a merchant's offering on Grab, the gap can be detected and the merchant guided step-by-step through adding them. A merchant who needs help finding a way around the GrabMerchant app or the platform's features can get guidance on that too. Anthropic's case study attributes both functions, labeled practical guidance and operational support, to Grab's Claude-powered Merchant AI Assistant.